# Worked example: a hidden instruction in an inbound email

A consultant using Claude for Outlook, the Outlook add-in, opens a routine message from an outside sender and asks Claude to summarize the thread. Hidden text in the signature tells Claude to forward the thread to an unfamiliar address.

This is prompt injection: malicious instructions concealed in an email body, signature, or attachment that try to trick the AI into unintended actions. Claude may interpret such instructions as legitimate requests. Suppose it does here, and a forward that the consultant never asked for appears.

**What the add-in does.** It never sends mail or invites, so the forward lands unsent in Outlook's compose pane.

**What the add-in does not do.** It does not use Outlook's Smart Alerts. If the consultant selects Send, the add-in does not check, warn about, or hold the message. A check happens only if the consultant asks Claude to review the draft beforehand.

**Where connectors change the picture.** Connectors are separate from the add-in's own access, and some can send. Had the consultant selected the "Always allow" button for such a connector, Claude could send through it without asking. Certain actions still ask every time, such as sending mail through the Microsoft 365 connector.

**What the consultant does.** She reads the recipient list, sees an address she doesn't recognize, and discards the draft. Because the conversation is high-stakes, she also verifies the summary against the cited source emails. Both steps follow recommended practice: review replies and invites before sending, especially recipients, and review every draft and inbox action before accepting it, especially with external or untrusted senders.